**Q: Per-chunk step in the Claude Cookbook's long-document summarizer: what's the code, and can I swap the function?**

In the Claude Cookbook guide "Summarization with Claude" (August 7, 2024), the Python function `summarize_long_document` splits the text and builds one summary per chunk with a list comprehension:

```python
def summarize_long_document(text, max_tokens=8192):
    chunks = chunk_text(text)
    chunk_summaries = [
        guided_sublease_summary(chunk, model="claude-haiku-5-5", max_tokens=max_tokens)
        for chunk in chunks
    ]
```

Here `chunk_text` is the guide's helper that slices the text into pieces, and `guided_sublease_summary` is its function that prompts Claude for a sectioned summary of a sublease agreement. You can swap it. The guide's `basic_summarize`, or any other summarization function, can handle the per-chunk step instead. The function then goes on to merge `chunk_summaries` in a final call to `claude-sonnet-5-5`.